A program manager setting up her new laptop wonders how Claude Desktop will know that the exported file she is importing belongs to her agency. The answer is part of **Export and import between computers**, the Claude for Government setting that lets members move their Claude Desktop data in a zip file.

The exported zip carries the tenant's ID as a label. The tenant is the agency's Claude for Government deployment. During import, Claude Desktop checks that ID against the tenant that the member is signed in to, so she should be signed in to her agency's tenant on the new laptop. The label is not encryption: the zip file itself is not encrypted, and she chooses where to save it.